**Translating working `ant` commands into cURL: what was the CLI doing for me?**

*Experienced user here. My `ant` commands for Google Cloud Storage setup succeed, and I need cURL equivalents for a colleague.*

With cURL, all three headers for Enterprise Frontier Safeguards (EFS, in beta) customer-owned storage setup are yours to write, on every request:

```bash
-H "authorization: Bearer $ANTHROPIC_AUTH_TOKEN" \
-H "anthropic-version: 2026-10-21" \
-H "anthropic-beta: efs-2026-10-01"
```

The `ant` CLI was sending your credential and `anthropic-version` automatically, as the Anthropic SDKs also do. The beta header was automatic only on External Storage requests, which act on Anthropic's record of your bucket. On workspace requests that set `inference_data_privacy`, the CLI and the SDKs leave it off, and there the caller passes `efs-2026-10-01`.